Prompt stuffing, meaning placing an entire large document in a Claude API prompt alongside the user's question, has four serious limitations. Prompt length has a hard limit, so the document might be too long to include. Claude becomes less effective with very long prompts. Larger prompts cost more to process, and they also take longer to process.